**Auto mode kept blocking Claude's code, so I approved it myself. Why am I now being asked about individual commands?**

That can happen in Code Mode, the experimental Claude Code feature in which Claude writes JavaScript that makes tool calls such as Bash, Read, or Edit. In auto mode, a classifier reviews the code Claude writes, not each tool call. When the classifier blocks repeatedly and you approve a piece of code yourself, Claude Code can ask you for permission about the tool calls inside that code. The prompts can also cover calls in earlier code that is still running, so you may be asked about a call from something Claude started before the code you approved.